**Why model responses arrive without `assistantResponses`**

A collector for Claude Desktop on third-party (3P) can receive Claude's replies, mid-task messages included, even though `assistantResponses` was never added to `otlpContentCapture`. It may also show a user's time zone and local time on prompts from the Claude tab when the **Location metadata** switch has not been turned off. Both effects come from the category that exports what users write, along with conversation titles and the names of projects that users have. That category, which brings model responses with it by default, is `userPrompts`.